**Claude Opus 5: tools for vision tasks**

Claude Opus 5 reaches its strongest vision performance when it has tools that let it iteratively analyze, crop, and visually verify its work. For vision tasks, tool use is a more cost-effective lever than thinking alone. A developer building chart or diagram analysis on the Claude API can give Claude Opus 5 such tools rather than relying only on the model's thinking.